`allowAllClaudeAiMcps` and `allowClaudeInChromeWithManagedMcp` are Claude Code MCP settings that apply alongside a deployed `managed-mcp.json`. With `allowAllClaudeAiMcps`, Claude Code loads the claude.ai connectors that it fetches itself. With `allowClaudeInChromeWithManagedMcp`, the built-in Claude in Chrome server is allowed to run. Both keys have the `Managed` scope, so they go only in settings that the organization deploys.